**Reviewing a PR that adds Claude tracing to our Java service. What SDK version should I check for?**

*The diff adds tracing code but leaves the `anthropic-java` line alone.*

Check that the line says 3.27.0 or later. For OpenTelemetry tracing, the Anthropic Java SDK dependency should be at least version 3.27.0, and a build file that declares an older version should be updated. The Gradle form:

```kotlin
implementation("com.anthropic:anthropic-java:3.27.0")
```

The Maven form:

```xml
<dependency>
    <groupId>com.anthropic</groupId>
    <artifactId>anthropic-java</artifactId>
    <version>3.27.0</version>
</dependency>
```

If the existing declaration is already at 3.27.0 or above, the PR can leave it untouched. If it is lower, ask the author to raise it in the same change.